# Prompt Review: Asking Claude Cowork for a Design Drift Report

A designer wants Claude Cowork to find drift, meaning places where the product departs from the design system. Her first draft reads:

```text
Check these screens against our design system.
```

**Reviewer's comments**

*Name what to check.* The draft has no checklist. Listing tokens, components, spacing and interaction patterns makes the criteria explicit.

*Ask for severity.* A rating on every finding tells whoever does triage what to fix this sprint.

*State the exclusions.* Telling Claude to skip compliant items keeps the report to real work, with no noise.

*Supply the references.* Screenshots, PR diffs, the tokens file and the component inventory belong together in one local folder, for example `Design-QA / Sprint-42`, which you open to Claude in the Claude desktop app. Tokens and inventory are then read from files and not remembered. The finished report is written back to the same folder.

**Revised prompt**

```text
Review the shipped screens and open PRs in this folder against our design system. For each one, list every place it drifts from our tokens, components, spacing, or interaction patterns, rate the severity, and suggest the system-compliant fix. Skip anything that already matches.
```

The revision also requests the system-compliant fix for each finding.

**Two refinements for a better draft**

First, place an example you like in the folder, and Claude matches its structure and voice. Second, append "flag anything you're not confident about", so that the draft shows you where to look first during your review.